# Design note: fallbacks in the Anthropic C# SDK's Vertex package

**Context.** Our application is written in C# and reaches Claude through Vertex AI. It depends on Anthropic.Vertex, the Anthropic C# SDK package whose Vertex provider first shipped in version 0.0.1 on 2026-02-12. We plan to call claude-mythos-5 and claude-fable-5, and we want a fallback path for refused requests.

**What version 0.5.0 delivered.** The release of 2026-06-09 contained two features that bear on this plan.

1. It added support for the models claude-mythos-5 and claude-fable-5, together with support for server-side fallbacks on refusal. In this arrangement the fallback is triggered by a refusal and is carried out on the server.
2. It added client-side fallbacks middleware. Middleware here means a component that runs inside the SDK client, in our own process. Its stated purpose was to serve API providers that do not support server-side fallbacks.

**How the two relate.** The features address the same concern from opposite ends of the connection. The deciding question is whether the API provider in use supports server-side fallbacks. Where it does, the server-side support added in 0.5.0 applies. Where it does not, the client-side middleware is the feature intended for that case.

**Decision.** We set 0.5.0 as the lowest acceptable version of Anthropic.Vertex, because releases 0.0.1 through 0.4.0 predate support for both models and both kinds of fallback. Before implementation, we will confirm whether our provider supports server-side fallbacks, and we will adopt the client-side middleware if it does not.